Declare a value, take its address, and place the pointer in a struct literal: those three steps configure adaptive thinking (Claude choosing its own amount of internal reasoning) in the Anthropic Go SDK for the Claude API. A one-call shortcut named `ThinkingConfigParamOfAdaptive` is not available. The value is a `ThinkingConfigAdaptiveParam`, the literal is a `ThinkingConfigParamUnion`, and the pointer goes in `OfAdaptive`. Both types can be found in `anthropic-sdk-go/message.go`.

```go
cfg := anthropic.ThinkingConfigAdaptiveParam{}
union := anthropic.ThinkingConfigParamUnion{OfAdaptive: &cfg}
```